A product manager needs two digests of the same vendor contract: a brief plain-language one for executives and a detailed one for counsel. His developer assumes this will take two separate systems.

Two prompts can do it. The Claude Cookbook guide "Summarization with Claude" (August 2024) describes guided summarization, in which the prompt explicitly defines a framework for the model to follow while summarizing. All of the steering happens through prompting. Changing the details of the prompt can make the summary more or less verbose, include more or less technical terminology, or pitch it at a higher or lower level. For legal documents, the framework can also name specific aspects to focus on. The guide's Python examples send such prompts to `claude-sonnet-5-5` through the Messages API. The developer writes one prompt asking for a short, high-level, low-jargon summary and another asking for detail and legal terms.